**Which open streams close without help?**

After a sandbox compromise, a public-radio archive's developer has revoked and replaced every credential that the sandbox could read. Her transcript-tagging agent runs on self-hosted Claude Managed Agents, and she wants to know whether anyone who stole a credential could still be receiving events.

The answer depends on what opened the event stream. A stream that a leaked key or a worker token opened can stay open until the servers are restarted, so revoking the credential doesn't always close it. A stream that a single sign-on token opened has a limit: it ends a minute after the token expires.

In her case a worker's environment key was readable from the sandbox, which makes a restart relevant. Before restarting, she checks whether the server has a database, because a restart erases a server that has none.